A platform lead is drawing a diagram for his team of what happens between submitting a task at claude.ai/code and seeing a branch on GitHub. He also wants to show what changes if the company supplies its own machines.

For an Anthropic-hosted Claude Code cloud session, there are four stages. The repository is cloned to an Anthropic-managed VM, and the setup script runs if one is configured. Internet access is then set from the access level of the environment, the saved configuration for sessions. Claude analyzes code, makes changes, runs tests, and checks its work. At a stopping point, it pushes its branch to GitHub.

A self-hosted environment changes the picture. The clone and everything after it run on the organization's own runners, and the operator configures network boundaries, setup, and push behavior.